`endpoint.url_validation` is the event name of Zoom's URL validation challenge, and the webhook example in the Zoom plugin for Claude (anthropics/knowledge-work-plugins) handles it first, ahead of the signature check. The handler hashes `payload.plainToken` with HMAC-SHA256, using `ZOOM_WEBHOOK_SECRET` as the key, and encodes the result as hex. Its JSON reply has two fields: the original `plainToken` and the hash as `encryptedToken`.

```javascript
if (req.body.event === 'endpoint.url_validation') {
  const hash = crypto
    .createHmac('sha256', process.env.ZOOM_WEBHOOK_SECRET)
    .update(req.body.payload.plainToken)
    .digest('hex');

  return res.json({
    plainToken: req.body.payload.plainToken,
    encryptedToken: hash
  });
}
```